Step 7 of the math-olympiad skill is calibrated abstention. If 3 revise cycles all fail, the skill stops, admits it and does not guess. It returns this form:

```
**Verdict**: no confident solution

**What was tried**: [approaches]
**What WAS proven**: [any lemma or partial result that survived verification]
**Where it breaks**: [the unfixed hole]
```

The skill holds that a wrong confident answer is worse than an honest "couldn't solve it." The metric it cares about is conditional accuracy: whether it is right when it says "solved."